**"Is this patch right?" and "Is the conversation healthy?" need different tools**

Both questions come up while removing history edits that invalidate `thinking` blocks on Claude API preserved-thinking models, including Claude Fable 5.2 and Opus 5.5+. Whether one patch is correct shows when the line describing its edit no longer prints for the two requests where the conversation first broke. Whether breaks have fallen end to end can be asked once all lines for those requests have disappeared, and no sooner. The first answer comes from the `prefix_diff.py` pair diff; the second comes from the replay probe.